Skills that draft customer-facing copy need to know whether a business sells to consumers, to businesses, to both, or to a specific niche. Local-service and retail skills need its service area or locations, and the business context benefits from a precise account of what the company actually sells, sharper than the owner's one-line description alone. In Anthropic's Small Business plugin, Claude is told to pull all three from the owner's site as part of the smb-onboard skill's website research step.